**Q: We're wrapping up a project and want to archive its Slack channel, though we may reopen it next year. Will Claude still remember the work?**

Archiving a Slack channel deletes no Claude Tag data. Claude doesn't respond while the channel is archived, and unarchiving it picks the channel's memory, routines, and sessions back up.

Check one thing before a long break. If your organization has a retention period, such as the **Retention period for Claude Tag sessions** setting on the Enterprise plan, it can still delete the channel's sessions once they've been inactive for longer than that period. That setting doesn't delete memory or routines, but deleted sessions can't be recovered, and a paused routine that ran in one may need to be set up again.